**I've been hunting through the admin pages for the toggle that disables personal connectors in Slack channels for our whole org. Where is it?**

There isn't one. Claude Tag offers no setting that switches off personal connectors in channels for an organization. Personal connectors are the tools members add to their own claude.ai accounts, which Claude can use for that member's own channel requests after they approve. If your goal is keeping a particular service out of channels altogether, handle it at the connector level: manage that connector in your organization's connector settings. The **Personal connectors** tab in the Claude Tag admin settings serves a different purpose, governing which results Claude holds for review.